**Q: I'm new to the Zoom plugin for Claude. I know what I want to build, but there are a lot of skills. Is there a place that says which ones go with which kind of project?**

Yes. The partner-built Zoom plugin in Anthropic's knowledge-work-plugins GitHub repository includes `zoom-general`, a cross-product reference skill, and that skill has a "Common Use Cases" table. Each row names a Zoom integration scenario, describes it briefly, and lists the plugin skills needed to build it. Meeting Automation, for example, lists `zoom-rest-api`, while In-Meeting Apps lists `zoom-apps-sdk` plus `zoom-oauth`. Every row also links to a use-case or reference file for that scenario, such as `use-cases/meeting-automation.md`. The skill itself is at `partner-built/zoom-plugin/skills/general/SKILL.md`.